**Q: Who decides how long Claude Mythos 5.2 reasons before it answers, me or the model? I'd like some say in it.**

The model decides, and you steer. Claude Mythos 5.2 uses adaptive thinking, in which the model chooses how much to think, and on this model it is always on. Your lever is the effort parameter, which steers that choice and defaults to `high` on the Claude API. Don't confuse this with extended thinking, the manual mode where a developer sets `budget_tokens`. That mode belongs to earlier models, so for Claude Mythos 5.2 the setting to tune is effort. Thinking effort is also one of the factors that affect actual latency.